# Worked example: a retried webhook reaches another Modal container

The Modal demo in Anthropic's claude-quickstarts repository (`managed-agents/self-hosted-sandboxes/modal`) starts one Modal Sandbox per managed-agent session when a `session.status_run_started` webhook arrives. The webhook is only a wake-up signal, and each delivery drains the self-hosted environment's work queue. This example follows one event that is delivered twice.

**First delivery.** Container A runs `modal_sandbox_webhook.py`, which records the event ID in that container's memory. It keeps "in flight" and "handled" as separate records. The poller claims the queued work item, and a Sandbox starts for the session.

**Retry on container A.** The event ID is already in memory, so the delivery is recognized as a duplicate.

**Retry on container B.** Modal may serve a retry from another container. Container B's memory holds no record of the event ID, so deduplication misses the repeat. For this reason the demo's README calls the deduplication best effort.

**Why the miss is harmless.** Nothing in the demo depends on the in-memory check, because two other properties hold:

- Claiming a work item is atomic on the server.
- A session's Sandbox is get-or-create. If a live Sandbox exists for the session, the webhook reuses it.

During any drain, on either container, the webhook also skips a work item whose environment is wrong or whose ID has the wrong shape.